Hana is building a nutrition feature for a sports club's app with the Claude API. Her prompt passes along an athlete's details and opens with "What should this person eat?" She actually wants a full day of meals that respects what the athlete cannot eat, but the prompt never says so.

The worked example in Anthropic's "Building with the Claude API" course starts from that same weak prompt. It applies the clear and direct approach, where clear means stating exactly what is wanted in simple language and direct means giving an instruction that starts with an action verb. The rewritten opening line is:

```
Generate a one-day meal plan for an athlete that meets their dietary restrictions.
```

Hana replaces her question with this instruction at the top of the prompt she sends to Claude.